**Test harness needs a deterministic call count of one. Python snippet for Claude Opus 5?**

My assertions expect a single tool call in the response, so "maybe none" won't do.

**Answer:** Claude Opus 5 supports forced tool use, so `tool_choice` type `any` is available. Add `disable_parallel_tool_use` to get exactly one call. With the Claude API's Python SDK:

```python
client = Anthropic()

response = client.messages.create(
    model="claude-opus-5",
    max_tokens=1024,
    tools=[
        {
            "name": "get_time",
            "description": "Get the current time in a given timezone",
            "input_schema": {
                "type": "object",
                "properties": {"timezone": {"type": "string"}},
                "required": ["timezone"],
            },
        }
    ],
    tool_choice={"type": "any", "disable_parallel_tool_use": True},
    messages=[{"role": "user", "content": "What time is it in Tokyo and London?"}],
)
print(response.content)
```

Be careful if the harness later swaps models. A model without forced tool use returns a 400 error for type `any`, and there you'd use `auto`, which allows at most one call.